Data leaving through an allowed host, an agent breaking out of its workload container, and the restoration of an earlier signed ceiling (the maximum-access file for a kind of agent) are gaps in one Claude Managed Agents sandboxing reference, by its own account. No proof addresses the first. The second is left to the boundary that OpenShell and Docker provide. The third is recorded among the open points. The reference that states these limits is openshell-policy in anthropics/claude-quickstarts.